Santiago, a QA engineer, switched on extra detail in Claude Code and now sees two token numbers: one beside the spinner while Claude works, and one at the right end of his bottom bar. They disagree, and he is about to file a bug.

Both are working as designed. The bottom bar is his status line, which displays his shell script's output. Outside fullscreen rendering, the right side of that row is where Claude Code shows system notifications such as auto-updates. Enabling verbose mode adds a token counter to this notification area.

That counter shows the size of his context as the last API response reported it. It is not the per-turn count that appears beside the spinner, so the two figures measure different things. When Santiago wants to know how large his context was at the last API response, the verbose mode counter is the one to read.